**`Artifact` tool output for the list action**

When the `Artifact` tool in the TypeScript Agent SDK runs its list action, `ArtifactOutput` takes a different shape from a publish result. Instead of one `url` and one `path`, it returns an `artifacts` array. Each row has a `title` and a `url`, and may add `updatedAt` and `lastViewedAt` strings. The optional `truncated` flag is set when more artifacts exist than the requested limit.

```typescript
// list branch of ArtifactOutput (other optional fields omitted)
{
  artifacts: Array<{
    title: string;
    url: string;
    updatedAt?: string;
    lastViewedAt?: string;
  }>;
  truncated?: boolean;
}
```